**Reading a 403 from the Claude API's service account creation call**

When an attempt to create a service account fails with HTTP 403, the response body field to inspect is `error.details.error_code`. The Claude API's general HTTP errors are possible on every method, and that includes the beta Create Service Account endpoint, `POST /v1/organizations/service_accounts`. Beyond those, this endpoint has a listed code tied to status 403, and its value is `sandbox_egress_restricted`.